Museum visitors ask an exhibit guide about the history of warfare. The guide runs on Claude Fable 5.2 through the Python SDK, and its developer wants a second model to take over automatically when a question is declined, with no extra round trip.

Server-side refusal fallbacks, a beta feature of the Claude API, re-run a policy-declined request on another model within the same call. The request uses `client.beta.messages.create`, a beta name and a `fallbacks` list:

```python
response = client.beta.messages.create(
    model="claude-fable-5-2",
    max_tokens=16000,
    betas=["server-side-fallback-2026-07-01"],
    fallbacks=[{"model": "claude-opus-4-8"}],
    messages=[{"role": "user", "content": question}],
)
```

This array form also accepts `server-side-fallback-2026-06-01`; any other `server-side-fallback-*` value returns a 400. The Batches API rejects `fallbacks`. It is unavailable on Amazon Bedrock, Vertex AI and Microsoft Foundry, and is not listed for Claude Platform on AWS; there, register the client-side `BetaRefusalFallbackMiddleware` instead.